When a doc is moved or renamed, a contributor should confirm that other files still link to it. When guidance has gone out of date and no longer matches how the plugin is currently structured, the contributor should remove it. Both requests are quality standards set by CONTRIBUTING.md, the contributing guide of the partner-built Zoom plugin for Claude in the anthropics/knowledge-work-plugins repository.